Reaching older events in the Activity Feed of Anthropic's Compliance API means moving forward in result order, since the newest activities come first. The parameter for that is `after_id`, filled with the `last_id` of the current response. Returning to the previous page uses `before_id` with the response's `first_id`. The word "after" refers to page order and not to time: each endpoint's sort order fixes the chronology, and chats are sorted oldest first, the opposite of activities.